`403 Package registry is download-only` from npm in a Claude Cowork task is the abbreviated version of a longer message, and it's the only form npm displays. The full wording reads:

```text
Package registries are download-only inside Cowork: publishing, unpublishing and account changes are blocked. Run those commands in a terminal on your own computer.
```

Both forms signal that Cowork blocked a publish command. Running that command yourself, in a terminal on your computer, is the way to publish.